**Choosing columns for a tracking table**

Oleg, a data analyst, is setting up a table to record who asked for a larger Claude budget, when they asked and how it ended. He has been guessing at column names and wants them to match the real data.

The example response of the Claude API's List Spend Limit Increase Requests endpoint, `GET /v1/organizations/spend_limit_increase_requests` in the beta organization part of the API reference, shows the shape. Each request object in `data` has ten fields: `id`, `actor`, `created_at`, `period`, `resolution`, `resolved_at`, `resolved_by`, `spend_summary`, `status` and `type`.

In that example, `type` is `"spend_limit_increase_request"`, `period` is `"daily"`, `status` is `"approved"` and `resolution` is `{"type": "decision"}`. Both `created_at` and `resolved_at` are timestamps like `"2019-12-27T18:11:19.117Z"`. Oleg plans extra columns for `actor`, `resolution`, `resolved_by` and `spend_summary`, which are nested objects.